A developer setting up Claude Models on Google Cloud (Anthropic managed) may want to confirm that Google credentials are in place on a machine. The SDK client takes its access token from Application Default Credentials (ADC), so ADC is the thing to test. On a machine with the gcloud CLI, the check is one command:

```bash
gcloud auth application-default print-access-token
```